**Why do Claude Java SDK structured outputs examples write `static class` for the response type? Style choice, or required?**

For a nested class, `static` is required. The Claude Java SDK turns JSON responses into instances of your class with the Jackson Databind library (`com.fasterxml.jackson.databind`), and Jackson is unable to instantiate a non-static inner class. Two declarations work for a schema class: a top-level class, or a nested class marked `static`.

```java
static class BookList {
    public List<String> books;
}
```

If `BookList` is nested inside another class and lacks that modifier, it is a non-static inner class, which Jackson can't create when the response arrives. Either add `static` or move the class to the top level.